About 6 minutes on Kubernetes, about 2 minutes on Docker Compose: a long turn in self-hosted Claude Managed Agents usually resumes within that time after losing its sandbox. The agent then finds `/workspace` intact, possibly with partial output from the tool call that was cut off. Its `/tmp` files are gone, and anything it ran in the background has not been started again. This is the handover that the 1-hour limit on a sandbox triggers.